**Q: Where does `/demand-received` save its output, and what's in the file?**

The `/demand-received` skill in Anthropic's claude-for-legal litigation-legal plugin writes its triage of an inbound demand letter to this path, where `[slug]` identifies the demand:

```
~/.claude/plugins/config/claude-for-legal/litigation-legal/inbound/[slug]/triage.md
```

At the top of the template is a work-product header, which is set by the plugin config and differs by role. The body then runs through the demand itself, the facts alleged, the legal basis cited, the threats the sender states, the portfolio cross-check against existing matters, the merit assessment, the response options, the deadlines, and a checklist of immediate actions.